Say an organization used only by your team is about to power a product for people outside the business, so its Verification Portal answer has to change from **Internal use** to **Customer use**. Check its circumstances first. Has your company accepted the Enterprise Frontier Safeguards terms (beta, Claude Platform)? Does the organization have Cyber Verification Program access, or zero data retention in any form? Those are examples of cases in which the switch goes through Anthropic support.